Ten minutes before a leadership meeting, the head of IT at a publishing house is asked two things: what the company has spent on Claude this quarter, and which models account for it. She starts adding up figures from old emails.

The Analytics dashboard in her Claude Enterprise account answers both. It is found in Analytics and shows the organization's usage and spend, including total spend and spend by model for the month, quarter, or year. She looks at the quarter, reads off the total, and checks the breakdown by model to see where the money sits. In an organization on usage-based billing, the Owner and Primary Owner roles can access all analytics. For row-level detail afterward, she can export the spend report, a CSV, from the same dashboard.